Twelve veterinary clinics each have their own Claude organization, and head office sits above them as the parent. The head-office developer wants one spending table split by the `cost_code` label that the clinics put on their projects. With the head-office key, the request fails with a `400` error.

Claude Platform's usage and cost analytics API (beta, header `analytics-usage-cost-2026-08-24`) lets a parent organization's key report across its child organizations. Project tags are an exception. Every organization has its own set of tags, so a parent key can neither group nor filter by one. The same restriction covers chat and session tags, which use `claude_apps` in place of `claude_project`.

The fix is to send the request once per clinic, each time with that clinic's Analytics API key, and merge the rows afterward:

```
group_by[]=tags.claude_project[cost_code]
```